**Rubrik Code Guardian scores its findings with CVSS, right?**

Yes. The Claude Marketplace listing for Rubrik Code Guardian, an AI code security service powered by Claude, calls this feature ranked findings. CVSS is the scoring system used, and the listing says the scores are given to confirmed issues. The stated purpose is prioritization: a team that receives confirmed issues with CVSS scores knows what to fix first. That fits the service's broader aim of finding the vulnerabilities that attackers would actually exploit.